**Which Zoom Video SDK Windows sample shows which advanced feature**

Five advanced capabilities of the Zoom Video SDK for Windows each have a dedicated sample, according to the samples reference in the Zoom plugin for Claude. For network quality statistics, look at VSDK_ServiceQuality; for live captions, VSDK_TranscriptionAndTranslation. Working with multiple video streams is shown in VSDK_MultiStreamVideo, and previewing devices before joining a session is shown in VSDK_PreviewCameraAndMicrophone. Custom share processing is the job of VSDK_ShareScreenPreprocessorDemo. The reference files all five under the category name "Advanced Features".